# Troubleshooting connector sign-up with Claude

These entries cover an authorization server that implements signing in with Claude (beta) for a remote connector. "Claude's request" means the authorization request that Claude sends to your server when someone connects.

**The browser bounces endlessly between your server and Claude's approval page.** Check whether you respond to `idp_hint=claude`, the parameter that asks you to sign the person in with Claude, on every visit. Act on it a single time per saved request.

**Two tabs get each other's connection.** Each validated request from Claude belongs in the browser session under its own fresh random value, along with the time you saved it. Your pages must carry that value so the tabs don't mix.

**Claude's request disappears after login.** If your server resets the session when a person logs in, move the saved request into the new session.

**New users run out of time.** Claude's request lasts 30 minutes. Trim your sign-up steps, and run them in the same browser session.

**Your product's refresh token for a person stopped working after they connected.** Look at the `scope` of the sign-in request you send to `auth.claude.com`. A new sign-in with `offline_access` can end the existing token, so omit it in the connector flow. The place to request it is a sign-in that starts from your product.

**A returning user has no way to log in.** Signing up with Claude creates no password with you. Add a Claude sign-in button alongside your other login options. Keep the page working for people who never get Claude's **Continue with Claude** dialog box, and decide how you'll handle those who lose access to Claude.